# Lab exercise: the same bug-report parser in Java and C#

In this exercise you turn a free-text bug report into an object twice, using structured outputs on the Claude API with `claude-opus-5-6`. Structured outputs make Claude's response JSON that follows a schema, and both SDKs derive the schema from a type you write.

**Step 1. Declare the Java type.** Put it at the top level of a file or nest it with the `static` modifier.

```java
static class BugReport {
    public String component;
    public boolean reproducible;
}
```

**Step 2. Attach it to the builder.** In Java the class goes into the parameters. `outputConfig(BugReport.class)` derives and validates the schema, and the builder then produces structured parameters.

```java
AnthropicClient client = AnthropicOkHttpClient.fromEnv();

StructuredMessageCreateParams<BugReport> params = MessageCreateParams.builder()
    .model(Model.CLAUDE_OPUS_5_6)
    .maxTokens(1024)
    .addUserMessage("Parse this report: export crashes every time.")
    .outputConfig(BugReport.class)
    .build();

StructuredMessage<BugReport> response = client.messages().create(params);
BugReport report = response.content().stream()
    .flatMap(block -> block.text().stream())
    .findFirst().orElseThrow().text();
```

The closing `.text()` delivers a `BugReport`, already parsed.

**Step 3. Repeat in C#.** Here the type goes on the method as a generic argument, and it can be any plain class or record. The SDK derives the schema, transforms it, and parses each text block into the type.

```csharp
var client = new AnthropicClient();

var response = await client.Messages.Create<BugReport>(new MessageCreateParams
{
    Model = Model.ClaudeOpus5_6,
    MaxTokens = 1024,
    Messages = [new UserMessageParam { Content = "Parse this report: export crashes every time." }],
});

if (response.Content.Select(block => block.Parsed()).OfType<BugReport>().FirstOrDefault() is { } report)
{
    Console.WriteLine(report);
}

public record BugReport
{
    public string Component { get; set; } = "";
    public bool Reproducible { get; set; }
}
```

**Step 4. Compare.** Both programs find the result among the content blocks: Java through `text()` on a stream, C# through `Parsed()` filtered with `OfType<BugReport>()`.